**Pairing session: building an approval form**

Priya and Tomás are writing a small Python SDK tool for their Claude Enterprise organization. It uses the Spend Limits API, which is limited to Enterprise organizations, to resolve increase requests, the records created when members click **Request more usage** in claude.ai.

**Tomás:** I want the form to prefill the figure that the member asked for.

**Priya:** There isn't one. The request holds no amount, so the admin types the new limit, and we send it as `amount` to `POST /v1/organizations/spend_limit_increase_requests/{id}/approve`.

**Tomás:** Then the admin needs context. Do we look up the member's spending separately?

**Priya:** Normally we don't. A pending request includes a live `spend_summary` with the requester's current effective limit and period-to-date spend. It might be `null` if it couldn't be computed, so the form needs an empty state.

**Tomás:** Here are the two buttons. Our Enterprise Admin API key has `write:spend_limits`.

```python
client = anthropic.Anthropic()
increase_requests = client.beta.organization.spend_limits.increase_requests

def on_approve():
    return increase_requests.approve(
        "slir_01AbCdEfGhIjKlMnOpQrSt", amount="75000", suppress_notification=True
    )

def on_deny():
    return increase_requests.deny(
        "slir_01AbCdEfGhIjKlMnOpQrSt", suppress_notification=True
    )
```

**Priya:** Each returns an object with `id` and `status`, which we can show as confirmation. We bill in USD, so `"75000"` is cents and means $750.00. Why is the notification suppressed?

**Tomás:** Our tool messages the member itself. Anthropic emails the member by default on approval or denial, and `suppress_notification=True` turns that email off, so nobody hears the result twice.